**Giving Claude information that won't be cited**

Sometimes a developer using citations on the Claude API has something to say about a document that Claude should take into account but never cite as a source. Such information can be attached to the document block separately from the text in `source`. Claude can draw on it while writing the answer, yet no citation can point to it. The place for it is the document's `context` field, a key at the same level as `source`, `title` and `citations`.